**MCP server reachable, OAuth flow still broken**

Claude may reach a remote MCP server without trouble while sign-in fails anyway. One cause lies on the authorization side: the requests that Claude sends to read the authorization server's discovery metadata originate from the very IP range used for MCP traffic, and they have to get through as well. Whatever filters traffic ahead of the identity provider needs to let Anthropic's published egress range in. The component to check in this case is the web application firewall, or WAF.